A freelance photographer who shoots homes for agents is asked to deliver a video file as well as stills. Before promising anything, she needs to know what format she would get and whether the footage will have motion and narration.

The Just Listed plugin for Claude includes a skill named `listing-video` that answers both questions. It makes a real estate listing video in MP4 format, working from photos and video clips. The skill applies smooth Ken Burns camera moves and adds transitions, music and a title. Narration comes from material the user provides, either their own recording or a pasted script.

She would therefore gather the photos and clips, plus a recording or script text for the voiceover, and could tell her client to expect an MP4. The video will also carry a small "Made with Just Listed" tag, as every Just Listed video does.